Kwame builds internal tools for a logistics company. He has installed the `anthropic` gem and loaded it in a Ruby script that should summarize delivery notes with Claude, but he has nothing yet to call methods on. He wonders which object represents the connection to the service.

In the Anthropic SDK for Ruby, that object is the client, and it is created with `Anthropic::Client.new`. The call accepts an `api_key` argument, the key used for access to the Claude API:

```ruby
require "bundler/setup"
require "anthropic"

anthropic = Anthropic::Client.new(api_key: ENV["ANTHROPIC_API_KEY"])
```

Kwame stores the result in a variable, here `anthropic`, and sends requests through it with `anthropic.messages.create`. Because the `ANTHROPIC_API_KEY` environment variable is the default for `api_key`, he may also leave the argument out.